**Q: Two of our docs disagree on tone. My understanding is that Brand Voice goes with the newer one unless the older one is marked official. Correct?**

That's correct. The ranking rules of the discover-brand skill in Tribe AI's Brand Voice plugin say that when two brand sources conflict, the more recent one wins, unless the older is explicitly marked as the "official" guide. The same rules tell Claude to always prefer the most recent version of any document and to weight the newest heavily when several cover one topic. Claude is also told to flag, in the discovery report, anything older than 12 months that isn't AUTHORITATIVE, the category for official, approved brand documentation.